**Q: Client name for Claude Models on Google Cloud, the Anthropic managed option? And can I count on every Claude API feature being there?**

The SDK client is `AnthropicGoogleCloud`. It is the way to access Claude Models on Google Cloud (Anthropic managed), and its usage is documented per SDK language together with credentials and settings.

You cannot count on full feature coverage, because some features are unsupported on this offering. Write down the Claude API features that your application depends on and compare them with the unsupported list for the Anthropic managed offering on Google Cloud before you commit to it.